**A custom role's effort cap and its default model**

An effort cap limits the highest effort level that members can select for a given Claude model. On Claude Enterprise plans, the organization can cap a model, and a custom role can have its own cap for that model too. Choosing a default model for a custom role does not remove the role's cap: if the role has one for that model, it still applies. The organization's cap is the ceiling, so a custom role can't set an effort cap above the organization's cap for the same model.